Cogent, a cybersecurity startup that builds Claude-based agents to fix vulnerabilities, is the subject of a customer case study on claude.com. The case study reports that Cogent's customers cut the time that critical vulnerabilities remain open by 97%. Remediation cycles, the span between a vulnerability's exposure and its fix, were compressed from days or weeks to minutes, according to the same account.